**Looking at a session that code started**

A school-timetabling app starts agent sessions from its backend whenever a principal requests a new schedule. One request produced an odd result, and the server's administrator has been writing throwaway scripts just to see what happened.

He can skip the scripts. The team runs self-hosted Claude Managed Agents, and its console, the webpage served at the same address as the API, opens more than the sessions begun in the browser. He selects **Sessions** in the sidebar and then selects the session he wants, including one that an application started through the API.

Role affects what is listed. As an administrator he sees everything on the server. A colleague with the `developer` or `user` role sees only sessions created under their own sign-in, and sessions created with the server API key appear only to administrators.